Archiving a federation issuer or a service account isn't possible on the Claude API as long as a non-archived federation rule points to it, so teardown has to remove the rule first. With the Anthropic Terraform provider you get that sequence by referring to resources rather than pasting ID strings, as in `anthropic_federation_issuer.github.id` and `anthropic_service_account.ci.id`. Use those references for the rule's `issuer_id` and its `target.service_account.service_account_id`.